If an asset's opening amount, plus inflows, minus outflows and fees, fails to arrive at its closing amount, TRES Finance shows a non-zero figure under Check (T) on the Running Token Reconciliation tab. An imbalance measured in fiat appears instead as a non-zero Check ($) on the Running Fiat Reconciliation tab. Both tabs belong to the Ledger Reconciliation report, and these readings of the columns come from the tres-report-analyzer playbook in the TRES Finance plugin for Claude Code.